**What does a single federation rule look like when the Claude API lists it? I'd like to know the ID format and the main fields.**

In the example response for List Federation Rules (`GET /v1/organizations/federation_rules`, beta organization API), each rule has `type` set to `"federation_rule"` and an `id` that starts with `fdrl_`. This excerpt uses the example's placeholder values:

```json
{
  "id": "fdrl_01SDCCSbTxrXDpWc1phhtcfK",
  "type": "federation_rule",
  "name": "prod-deploy-pipeline",
  "description": "description",
  "attributes": { "foo": "string" },
  "issuer_id": "issuer_id",
  "issuer_name": "issuer_name",
  "oauth_scope": "oauth_scope",
  "token_lifetime_seconds": 0
}
```

The rule also carries two nested objects, `match` and `target`, along with workspace, timestamp and actor fields that are omitted from this excerpt.